**`idp_hint` and identical options in Claude's sign-up dialog box**

`idp_hint` is an authorization URL parameter that Claude adds as `idp_hint=claude` in sign-up from your connector (beta). When both options in Claude's dialog box work the same way, check three causes in order:

1. The browser is logged in to your product, so your server might skip to your permission screen for both options. Log out and try again.
2. Your authorization URL has its own `idp_hint` value, so Claude doesn't add `idp_hint=claude`. Tell Anthropic support.
3. Your server doesn't read the parameter. Check the code that handles `idp_hint`.